A fintech team keeps its Slack configuration for Claude in code and wants one script to set an organization-wide baseline above all of its workspaces. The developer can't find the operation for it.

No such operation exists. Claude Tag settings have three levels: the channel, its workspace and the organization's Slack defaults. The Claude Tag API (beta, Claude Enterprise organizations only) updates the first two with Update Slack Channel and Update Slack Workspace, but the Slack defaults can't be changed through the API.

An organization owner changes them in claude.ai, mostly on the **Slack** page at https://claude.ai/admin-settings/claude-tag/channels/slack. The developer should ask an owner to make the organization-wide change there, and limit the script to workspace and channel values, which take priority over the defaults for settings like `enabled` and `model`.